Chain 3, the unattended overnight run of Claude for Manufacturing, is told to do three things wherever an attended run would ask before relying on something. First, it shows the result labelled provisional, so the page is still useful at the 6am meeting. Second, it shows both sides verbatim, in the spelling each data source actually used. Third, it lists what it relied on as proposed, awaiting approval, for a person to accept or reject when they read the page.